Programmatic tool calling names specific offerings on Google Cloud and Microsoft Foundry. On Google Cloud the listing is for Claude Models on Google Cloud (Anthropic managed), and on Microsoft Foundry it is for the offering hosted on Anthropic. Both provide the feature, in which Claude calls your tools from code in a code execution container, through the Messages API. Their model support is identical: the same 18 Fable, Mythos, Opus, Sonnet, and Haiku models.